**Reading the URL: collection path and memory path**

The HTTP interface for memories in a Claude Managed Agents memory store (beta) uses two paths, and the path tells you whether a `POST` adds something or changes something.

The collection path is `/v1/memory_stores/{memory_store_id}/memories`. A `POST` to it creates a memory at the `path` you supply. The Python SDK call takes the ID of the store, here `store.id`, plus `path` and `content`:

```python
mem = client.beta.memory_stores.memories.create(
    store.id,
    path="/preferences/formatting.md",
    content="Always use tabs, not spaces.",
)
```

Create does not overwrite. It cannot be used to change a memory that already exists.

The memory path appends an ID: `/v1/memory_stores/{memory_store_id}/memories/{memory_id}`. A `GET` on it returns the latest version of that memory with its full content. A `POST` on it is an update, which can carry new `content`, a new `path`, or both together. Supplying a different `path` is a rename, so this call moves the memory created above to an archive path:

```python
client.beta.memory_stores.memories.update(
    mem.id,
    memory_store_id=store.id,
    path="/archive/2026_q1_formatting.md",
)
```

Notice that the update finds its target through `mem.id`. The `path` argument is the new location.

Code that sets beta headers explicitly needs care on these routes. On the Claude API, memory store calls use `agent-memory-2026-07-22`, and sending it together with `managed-agents-2026-04-01` returns a `400` error. On Amazon Bedrock, memory store requests use `managed-agents-2026-04-01`, and `agent-memory-2026-07-22` should not be sent.